A finance-tools developer at an engineering consultancy is asked to pull Claude usage into the company's reporting system. The company is a Claude Enterprise organization, and the sample script she inherited expects a key starting with `sk-ant-admin`.

The beta Usage and Cost Analytics API (`GET /v1/organizations/analytics/usage` and `/cost`) serves both kinds of organization, but each uses its own credential:

| Organization | Credential |
| --- | --- |
| Claude Console | Admin API key (`sk-ant-admin...`) or `org:admin` OAuth token |
| Claude Enterprise | Key with the `read:analytics` scope |

Her script was written for a Console organization. For her company, she needs a `read:analytics` key, a scoped key of the kind that the primary owner creates in claude.ai. If she later reports on a Console organization, the SDKs read an Admin API key from `ANTHROPIC_API_KEY` and an OAuth token from `ANTHROPIC_AUTH_TOKEN`.